**Q: Trimming our EFS checklist to the bare minimum. What can be cut?**

Just one item. Planning for Enterprise Frontier Safeguards (EFS, in beta) on Claude Platform on AWS covers three steps: getting access for the organization, attaching a customer-managed key, and using customer-owned storage. Access and storage are required; the customer-managed key is the only optional one. If you do keep it on the list, weigh its consequences: attaching the key is permanent, it turns off some features, and it can permanently turn on Access Transparency, which records Anthropic personnel access to the data that it covers. Dropping the key doesn't guarantee Access Transparency stays off, since customer-owned storage can also turn it on permanently.